A finance analyst notices that the engineering team's per-use bill for its AI coding tool changes every month and asks whether flat per-person plans would be cheaper.

Pseudocode in the Claude Code ROI guide by Kashyap Coimbatore Murali compares the two. It sums 30 days of pay-as-you-go spend, counts active users, and projects each subscription tier at the per-user prices the guide lists: $20/month for Claude Pro (1x capacity), $100/month for Claude Max 5x and $200/month for Claude Max 20x.

```
currentMonthlyCost = sum(claude_code.cost.usage) over last_30d
activeUsers = count(distinct user.account_uuid) where claude_code.session.count > 0
proTierCost = activeUsers * 20
maxTier5xCost = activeUsers * 100
maxTier20xCost = activeUsers * 200
subscriptionSavings = currentMonthlyCost - recommendedTierCost
```

An active user is any distinct `user.account_uuid` with at least one session. The final line gives the projected savings, or the additional expense, as current monthly cost minus the recommended tier's cost.